Priya runs IT for a mid-sized logistics company that rolled out Claude to its staff. At the next leadership meeting she has to say whether people find it useful, and so far she has only a few remarks overheard in the hallway. She wants to ask the staff directly.

Because her company is on Claude Enterprise, she can use in-app surveys, which are now generally available for that account type. An in-app survey asks an organization's team members how Claude is helping them, and it reaches them inside Claude itself as a short card. Two decisions rest with admins like Priya: which questions the survey contains and who gets it. She can therefore settle on the questions that leadership cares about and choose the members whose answers she needs.